**Q: Who decides how often an MCP client polls for events? And what stops a buggy server from making my client hammer it nonstop?**

The server recommends the interval and the client guards against abuse. In the MCP Events extension as accepted in SEP-3415 (Final, created 2026-10-05), each `events/poll` response includes `nextPollMs`, which lets the server tune polling frequency. It can back off when it is rate-limited upstream or speed up when it sees activity. On the client side, implementations SHOULD apply a configurable floor, 1000 ms by default, so that a misbehaving server cannot induce a tight loop. Note that `nextPollMs` is ignored when the response has `hasMore: true`, meaning further events are waiting. Later protocol changes appear in the current MCP specification.